**Q: One of my colleagues got a new laptop last month and brought her stuff over with a Claude Desktop export. We're moving from our cloud provider to Claude Enterprise soon. Is the usual 4.16336.0 good enough for her machine?**

No. A computer that a user moved to with a Claude Desktop export needs Claude Desktop 5.11492.0 or later, installed before the configuration change to Claude Enterprise. Releases earlier than that leave out three things from the export:

* its scheduled tasks
* its projects that have no sessions
* the project instructions that the user accepted

If Anthropic has turned on the migration of memory for your organization, her laptop, like every other computer, needs 6.6395.0 or later instead.